**Q: AI-generated UIs come out accessible automatically these days, right? I figured I could skip that step.**

No. Claude Academy's course "AI Fluency for Builders" warns that AI does not get accessibility right by default. It gives builders two jobs. First, specify accessibility: put the requirements in the description of what AI should build. Second, audit what comes back, even when you asked for accessibility up front.

The course's lesson "Discernment for user experience" names three checks for an AI-built interface: color contrast, screen reader and keyboard navigation. Its exercise also has learners run a quick accessibility audit and document what AI missed.